# Decision Guide: Does This Note Belong in CLAUDE.md?

These questions apply the update guidelines of the claude-md-improver skill, from Anthropic's CLAUDE.md Management plugin, to a candidate note for a project's CLAUDE.md memory file.

**Does it fall into an excluded category?** The guidelines name four: obvious code information, generic best practices, one-off fixes and verbose explanations. A note that matches one of them should not be added as written.

**Does it describe a bug that was fixed once?** Leave it out. A line reporting that a certain commit repaired the login button describes something that won't happen again, and it adds clutter.

**Does it describe a way of testing that worked?** Add it, because it establishes a pattern that works. The guidelines illustrate this with:

```markdown
## Testing

For API endpoints: Use `supertest` with the test helper in `tests/setup.ts`
Mocking: Factory functions in `tests/factories/` (not inline mocks)
```

**Does it record a quirk of configuration?** Add it as environment-specific knowledge. Two sample entries are given:

```markdown
## Config

- `NEXT_PUBLIC_*` vars must be set at build time, not runtime
- Redis connection requires `?family=0` suffix for IPv6
```

**Is the content useful but long?** Shorten it. The guidelines' bad example is a paragraph that explains what JSON Web Tokens (JWT) are before getting to the project's own setup. Their good example fits on one line:

```markdown
Auth: JWT with HS256, tokens in `Authorization: Bearer <token>` header.
```